Three minutes without growth is the point at which a translation worker counts as failed in the Claude Code Migration Kit. The orchestrating Claude polls the number of translated files on disk, expects it to rise each time, and on a stall retrieves the worker's output from disk or the journal and reports what happened. The human is not expected to spot these stalls; healing them falls to Claude. `prompts/04-translation-kickoff.md` names this rule the progress invariant.